**Q: Does `get_usage` in the Claude Agent SDK for TypeScript offer a finer utilization percentage? I'd like a decimal on my usage meter.**

Version 0.3.335 of the SDK added `utilization_precise` to the `get_usage` response. It appears on the rate-limit windows and on the `model_scoped` rows, and it gives the same utilization percentage to one decimal place.

The field is present only when the server sends it, so your meter can't assume that it is there. Show `utilization_precise` when a window or row includes it, and fall back to the percentage that the response already carried when it is missing.